**We already stream the entire Compliance API Activity Feed into our SIEM. Do I have to build a second integration to see what happens on the claude.ai Security posture page?**

Not for the changes. If your security information and event management (SIEM) system ingests the whole Activity Feed, the changes recorded by the Security posture page are already arriving with everything else.

The Compliance API gives security tools two kinds of Security posture data: the changes the page records, which travel through the Activity Feed, and the current results, which come from an endpoint you call. Reading feed activities takes the `read:compliance_activities` or `read:org_audit` scope, while the results endpoint takes `read:compliance_org_data` or `read:org_audit`. This applies to Claude Enterprise organizations that have Security posture available and whose parent organization has the Compliance API enabled.